# Troubleshooting access after a Claude Enterprise custom role rollout

**A member's custom role seems to have no effect.**
Check the member's role in Organization settings > Members. Custom role capabilities apply only when that role is "Custom." People who hold User, Admin, or Owner draw their permissions straight from those roles, so custom roles don't apply to them.

**A migrated member lost all governed features.**
The member was probably switched to "Custom" without coverage. Each migrated member needs to be in at least one group that is assigned to a custom role, and a member who lacks that loses access to every governed feature. Check both halves: that the member is in a group, and that the group is assigned to a custom role.

**A former Owner or Admin no longer has that access.**
Changing an Owner or Admin to "Custom" removes their Owner or Admin access. Leave these people out of a migration unless you mean to replace that access with custom role permissions.

**A feature is on for the organization, but some members can't use it.**
With custom role permissions in place, this is intended. The organization-level toggle makes a feature available for role-based assignment. It doesn't switch the feature on for everyone, and custom role permissions decide who can use it.

**A group lists people from another organization.**
This happens when multiple organizations sit under one parent organization. Groups are managed at the parent and propagate to all child organizations, so outside names can appear. Those people have no access to your organization as a result: the group's custom roles grant capabilities only to members of your specific organization.